**Claude Platform on AWS: why didn't our key managers get the revocation email?**

We disabled our customer-managed key on Claude Platform on AWS. I understood that people who manage encryption keys get an email, but they saw nothing.

**Answer:** That rule doesn't hold on your platform. On Claude Platform on AWS, and also on Claude Models on Google Cloud (Anthropic managed), Anthropic usually emails the person who completed your organization's setup when a customer-managed key (CMEK) is revoked or disabled. That email goes out instead of the one to members who can manage encryption keys, so ask whoever did the setup. A CMEK is the key in your own key management service that Anthropic encrypts your data with. Access to it comes through Enterprise Frontier Safeguards, currently in beta, or Enterprise Data Controls.